To prove that a new integration works end to end, the developer of a vineyard harvest-planning tool wants a smoke test: send one small file to Claude Platform, fetch it again, and compare the two copies.

The Claude Files API has one operation for each direction. UploadFile sends the file up with a `POST` to `/v1/files`. DownloadFile brings its content back with a `GET` to the file's own path plus `/content`:

```
POST /v1/files                     UploadFile
GET  /v1/files/{file_id}/content   DownloadFile
```

The `/content` suffix matters for the comparison. A `GET` to `/v1/files/{file_id}` without it is GetFile, which returns the file's metadata, and that would never match the original. Both requests need an API key and an `anthropic-version` header such as `2026-10-21`. Neither needs a beta header, because the Files API is out of beta.